**Worked example: reading a fourth-quarter P&L from /financial-statements**

A controller using the finance plugin from Anthropic's knowledge-work-plugins repository runs its financial-statements skill, which generates income statements, balance sheets and cash flow statements with period-over-period comparison and variance analysis. She wants a P&L (profit and loss statement) for the fourth quarter of 2024:

```
/financial-statements quarterly 2024-Q4
```

The skill's template tells Claude how to arrange the income statement, so she knows where to look. At the top are product, service and other revenue, adding up to total revenue. Cost of revenue comes next, followed by gross profit, and directly under gross profit she finds gross margin as a percentage for both the current and prior periods:

```
GROSS PROFIT                  $XX,XXX    $XX,XXX    $X,XXX     X.X%       $XX,XXX   $X,XXX
  Gross Margin                XX.X%      XX.X%
```

Moving down, she reads three operating expense lines: research & development, sales & marketing, and general & administrative. These sum to total operating expenses, after which the template places operating income (loss) with operating margin beneath it.

Below the operating result sits other income (expense), made up of interest income, interest expense in parentheses, and a line called other, net. Income before taxes follows, then income tax expense. The statement ends with net income (loss) and net margin, again shown for the current and prior periods.

Before the statement goes anywhere, it needs review. The skill assists with financial statement workflows but does not provide financial advice, and it says that qualified financial professionals should review all statements before they are used in reporting or filings.